**Q: We adopted structured outputs during the beta and our Claude API requests use a top-level `output_format`. A teammate says that's the old spelling. What changed?**

Your teammate is right. When structured outputs, the Claude API's schema conformance feature, left beta on January 29, 2026, the parameter moved:

```text
Before: output_format
After:  output_config.format
```

The setting is now a `format` field nested inside `output_config`. That release covered Claude Sonnet 4.5, Claude Opus 4.5 and Claude Haiku 4.5 on the Claude API, with no beta header required.

Existing beta users were allowed to keep using the beta header, `structured-outputs-2025-11-13`, during a transition period. To adopt the non-beta path, move the setting to `output_config.format` and drop that header.